**I'm new to this. After booking a client's Square activity through Claude with the Numbers Game plugin, how can I check that the books agree with Square?**

Ask for a tie-out. In the Numbers Game – Square plugin, listed in the Claude marketplace as NumbersGame MCP Square, "tie out" means comparing Square's totals with what was booked. The same function shows what was held back and why, so you see the reason for a held-back item along with the comparison. The plugin's tool list includes `square_tie_out`. Accounting firms use the plugin to book each client's Square point-of-sale activity, such as monthly sales summaries, payouts and fees, into that client's QuickBooks Online or Xero books.